`generated_files` in a Get chat messages response is one of two places to find the IDs of files that Claude gave a user; the other is `files` on assistant messages. A Claude Enterprise organization using the Compliance API collects each `claude_file_` ID from both fields while the claude.ai chat still exists. After deletion, Get chat messages stops returning these IDs, and no endpoint lists leftover files by chat. The collected set can be incomplete, because the endpoint might not list every file that remains.